**Does the thinking troubleshooting advice cover my Claude model?**

Before applying a fix for a thinking problem, a developer can match the model string in the request against the supported list for Claude API thinking troubleshooting. A Haiku user looks for `claude-haiku-5-5` or `claude-haiku-4-5-20251001`. Sonnet is covered by `claude-sonnet-4-6`, `claude-sonnet-5`, `claude-sonnet-5-5` and `claude-sonnet-5-6`. Opus entries are `claude-opus-4-5-20251101`, `claude-opus-4-6`, `claude-opus-4-7`, `claude-opus-4-8`, `claude-opus-5`, `claude-opus-5-5` and `claude-opus-5-6`. Fable appears as `claude-fable-5`, `claude-fable-5-1` and `claude-fable-5-2`, and Mythos as `claude-mythos-preview`, `claude-mythos-5`, `claude-mythos-5-1` and `claude-mythos-5-2`.